"Give the run a one-hour time limit" is a sample instruction for an agent in Claude Managed Agents (beta) that has dynamic workflows turned on. It addresses how long a workflow run, the server's background execution of a multi-agent program the agent wrote, should last. A companion instruction addresses the division of labor: "In a run, use one agent per contract," then a second agent reviews all of the contracts for missed findings, and whatever fails review is redone and checked once more. Dynamic workflows need the `multiagent_20261001` type, which Amazon Bedrock doesn't offer.